**Who in a Claude Enterprise organization adds the connector for a tunneled MCP server, and which OAuth client options do they get with Tunnel OAuth configuration?**

Adding the connector takes an Owner, which covers both the Owner and Primary Owner roles.

Tunnel OAuth configuration is the connector setting that holds the OAuth endpoint URLs so that Claude doesn't depend on the URLs in your metadata documents. It works with two kinds of client: one created through dynamic client registration, or an OAuth client that you registered with the authorization server yourself. As soon as the Owner turns the setting on, the form selects **Your own OAuth client**. If you plan to use your own client, register it beforehand and record its client ID.